**I've written plenty of review checklists for associates. What should the custom instructions in a Claude NDA review Project actually cover?**

Claude Academy's NDA review example is a useful model. Its custom instructions direct Claude to do five things:

- Reference the NDA Review Standards Guide, the firm's standards document stored in Project knowledge, for every review.
- Apply the three-part comment structure consistently: issue identification, risk level, and a recommendation with alternative language.
- Use the correct severity indicators.
- Flag escalation triggers explicitly.
- Run a quality checklist before delivering.

The three-part structure in that example came from patterns Claude identified in the firm's own playbook, template and unacceptable terms list.